Three things can leave the virtual background option absent or grayed out in the Zoom Meeting SDK for Web: hardware limitations, a browser without support (Safari, iOS and Android are named), or the lack of SharedArrayBuffer. The troubleshooting guide of the partner-built Zoom plugin in anthropics/knowledge-work-plugins advises checking support first. A `success` callback receives `data`, in which `data.result.isSupport` says whether the feature is supported and `data.result.reason` explains why when it is not. That callback is passed to `ZoomMtg.isSupportVirtualBackground`.